**We have two Claude Managed Agents jobs: one summarizes a codebase, the other ships fixes. Can both use the same read-only fine-grained PAT?**

Only the summarizer can. A fine-grained GitHub Personal Access Token with `Contents: Read`, passed as the `authorization_token` of a `github_repository` session resource, limits the session to cloning. That suits a job that just studies the code.

The job that ships fixes needs `Contents: Read and write`, the level required to push changes and create pull requests. For pull requests the permission isn't the whole story: the agent also needs GitHub MCP server access for the `create_pull_request` tool, because the mounted repository provides filesystem and git access only.